**Why a cancelled MCP task can still complete**

A Model Context Protocol client may ask to stop a long-running task, receive an empty result in acknowledgment, and later find the task `completed` or `failed` rather than `cancelled`. The Tasks extension permits this. Servers honor such requests when they can but are not obligated to halt the work, a behavior called cooperative cancellation. The request in question is `tasks/cancel`.